**Comparing agent memory with its state six months ago**

The built-in history of a Claude Managed Agents memory store (beta) can't be counted on for that comparison. Snapshots are held for 30 days after being written, and older ones might be deleted afterward, apart from the recent snapshots of a memory that is still live. Preserving more means exporting the snapshots through the API while they are retained. The snapshots in question are memory versions, identified by `memver_...` IDs.